# How a request to Claude Platform on AWS gets its signature, address and workspace

A call to Claude Platform on AWS uses the same API endpoints as the first-party Claude API, but it differs in base URL, authentication method and a workspace header. Anthropic's client SDK therefore includes a client made for this platform, called `AnthropicAWS` in Python and currently in beta. It signs requests with AWS Signature Version 4 (SigV4), derives the base URL from the AWS region, and adds the `anthropic-workspace-id` header.

## Proof of identity

The client looks for a credential in five places and stops at the first one it finds. Three are arguments given at construction: `api_key`, then `aws_access_key` together with `aws_secret_key`, then `aws_profile`. Two belong to the surroundings: the `ANTHROPIC_AWS_API_KEY` environment variable and, as the final fallback, the default AWS credential provider chain.

Whichever one wins also fixes the authentication method. The first and fourth entries are API keys, and they travel in an `Authorization: Bearer` header. The second, third and fifth are AWS credentials, and they lead to SigV4 signing. The two methods alternate down the list, so neither outranks the other in general. A named profile passed in code beats an API key in the environment, while an API key passed in code beats everything.

## Destination

The region serves two purposes: it is an input to the SigV4 signature, and it is used to build the base URL. No region is assumed. A client that needs one and finds none fails with an error.

The exception follows from those two purposes. With an API key there is nothing to sign, and with `ANTHROPIC_AWS_BASE_URL` set there is no URL to build. When both conditions hold, the client works without a region.